`PARTIAL` is a read status in the alts-brief skill of Anthropic's Claude for Financial Advisors plugin, and such a return is used as far as it goes. Filled fields enter the brief as returned. Each unfilled field is marked "— pending [source]", naming the platform and the reason the read gives. Claude is told never to re-read to fill the gaps. A read stops at `PARTIAL` only where going on would take a write, which no read in the skill makes, or where every call it made returned an error. A read with some calls answered and others erroring comes back `OK`.